**Q: Does Claude have to add up every contractor bill in Xero to build my 1099 list, or is there a shortcut?**

There is a shortcut, and the tax-season-organizer skill in Anthropic's small-business plugin tries it first. In Xero year-end mode, the first read is `get_1099_report_summary`. According to the skill's guide, Xero already computes the 1099 view for a US organisation, so a single call returns the payees, their totals for the year and each contact's tax-ID status. The skill tells Claude to treat that result as the candidate list and skip ahead to the W-9 check. Reading individual bills with `get_bills` comes second, used when the summary is unavailable or to cross-check it.